The button-actions example in the Zoom plugin's team-chat skill, a file in Anthropic's knowledge-work-plugins GitHub repository, describes how buttons behave in Zoom Chatbot API message cards. According to that example, a button placed in a message card sends a webhook when someone clicks it. The click reaches the app as a call from Zoom to the app's webhook, and the app's handler decides what to do with it. The file sits at `partner-built/zoom-plugin/skills/team-chat/examples/button-actions.md`.